**Which currency a returning Claude subscriber is offered**

What new subscribers in a region are offered, whether a single currency or a set of currency options, also determines what a returning subscriber can pay in. This applies to a person who canceled a web-purchased Claude Pro, Max, or Ultra plan, waited for the end of its term, and is now buying one of those plans again. That re-purchase is the step at which the subscription currency moves to the region's new-subscriber offering.